**Q: I usually have several serial devices attached. How does m5-onboard choose a port if I leave off `--port`?**

In the m5-onboard skill from the cwc-makers plugin, the `detect.py` script picks the most likely candidate when `--port` is omitted. It looks for a native-USB ESP32-S3, which appears as `/dev/cu.usbmodem*` on macOS, `/dev/ttyACM*` on Linux and `COMx` on Windows, or for a CH9102/CP210x UART bridge on older boards. Bluetooth-serial ports are filtered out. When several candidates are present, the script asks which one to use. The skill gives Claude a matching instruction: with multiple devices plugged in, it should ask the user which port to target and not guess.